The Claude for Nonprofits plugin has marketing skills, which Anthropic presents under the heading "Reach more people, in your voice." They can plan a campaign suited to the team the nonprofit has, draft in the organization's voice, and turn a report into a deck. They can also give a second read before anything goes out.